**Reaching a computer's files from Claude Mobile, the web, or a scheduled task**

A member who wants to get at the files, apps, and browser on their computer from Claude Mobile, Claude on the web, or a scheduled task depends on one setting in a Claude Enterprise custom role: Computer access. Chats in the new unified Claude experience that connect to the computer are covered by it too. Turning it off leaves Claude Desktop sessions on that computer as they were. It also leaves Claude Code remote control alone, since controlling local Claude Code sessions from claude.ai/code or Claude Mobile has its own capability.